A QA lead, Beatriz, wrote a testing skill with a small rule at the top of its file that waves through test commands. After Claude Desktop updated, that approval stopped counting, although the rule that blocks risky commands still works.

Her rule is a header hook, defined under the `hooks` key of the file's frontmatter. With Claude Desktop 19.9903.1 or later, in **Auto mode**, a hook in the header of a skill, slash command, or sub-agent doesn't approve a tool call. Such a hook can still deny a call or ask, which explains why her blocking rule is unaffected.

To get the approval back, Beatriz moves the approving part to the plugin's `hooks` directory or to a settings file on the host, and takes it out of the header. She first checks what it approves, since it will then run in every session that loads it.